An organization's rules and permissions stay with LeanData when Claude is connected to LeanData Orchestration and Scheduling, and LeanData enforces them from start to finish. Reasoning is the part that falls to Claude. This division of labor is how the Claude marketplace listing describes its plugin for that connection, the LeanData MCP.